**Q: Need to grab Write tool arguments from an Agent SDK stream in Python. Pattern?**

The Claude Cookbook chief of staff notebook (September 2025) does this to catch plans that an agent sends to the Write tool during plan mode. It iterates over `msg.content` of each Claude Agent SDK message, checks that `block.type == "tool_use"` and `block.name == "Write"`, and confirms that `block.input` is a dict. It then reads `block.input["content"]` and `block.input["file_path"]` when those keys are present. Attribute access is guarded with `hasattr`, so messages and blocks without those attributes are skipped.

```python
if hasattr(msg, "content"):
    for block in msg.content:
        if hasattr(block, "type") and block.type == "tool_use":
            if hasattr(block, "name") and block.name == "Write":
                if hasattr(block, "input") and isinstance(block.input, dict):
                    if "content" in block.input:
                        write_tool_content.append(block.input["content"])
                    if "file_path" in block.input:
                        write_tool_paths.append(block.input["file_path"])
```